The SKILL.md template in Anthropic's ppt-template-creator skill (anthropics/financial-services repository) includes a python-pptx content slide example. It picks out the title by placeholder type, `ph_type == 1`, and the body by placeholder `idx`. Two level-0 headers and their level-1 bullets share one text frame. All wording, including the revenue figure, is sample text.

```python
slide = prs.slides.add_slide(prs.slide_layouts[[CONTENT_IDX]])
for shape in slide.shapes:
    if hasattr(shape, 'placeholder_format'):
        ph_type = shape.placeholder_format.type
        idx = shape.placeholder_format.idx
        if ph_type == 1:
            shape.text = "Executive Summary"
        elif idx == [BODY_IDX]:
            tf = shape.text_frame
            for para in tf.paragraphs:
                para.clear()
            content = [
                ("Key Findings", 0),
                ("Revenue grew 40% YoY to $50M", 1),
                ("Expanded to 3 new markets", 1),
                ("Recommendation", 0),
                ("Proceed with strategic initiative", 1),
            ]
            tf.paragraphs[0].text = content[0][0]
            tf.paragraphs[0].level = content[0][1]
            for text, level in content[1:]:
                p = tf.add_paragraph()
                p.text = text
                p.level = level
```